**Changing the model behind a DataRobot agent application**

A DataRobot agent application may need a different large language model (LLM), or a move from one LLM integration to another, for example to LLM Gateway. The choice in such a switch is among the integrations that the project supports. Both changes count as configuring LLM integration, and the Claude marketplace plugin DataRobot Agent Skills assigns that task to the skill `datarobot-agent-llm-selection`.